**Subagents in Cowork**

Subagents are additional agents that Claude can spin up in Cowork, on request, to handle independent tasks at the same time. They suit tasks that don't depend on each other. In vendor onboarding, updating the vendor tracker and generating the contract are such a pair, so you can ask Claude to spin up subagents and run the two in parallel.